**Q: Sent `@Claude connect` in Slack while setting up Claude Tag. No code, just "This workspace's Claude app installation is out of date — it hasn't granted the [permission name] permission(s)." What does that mean?**

The Claude Slack app needs a permission that wasn't part of the app when your workspace approved it, so the app was never granted it. The reply names the missing permission or permissions. Claude can't issue a link code until that is resolved. The link code, also called the pairing code, is what links your Slack workspace to a Claude organization. A Slack admin has to either reinstall the Claude app or approve its updated permissions. After that, send `@Claude connect` again to ask for the code.